**Skillfully's first reason for selecting Claude**

Skillfully, a recruiting company that builds AI job simulations, evaluated several AI solutions before selecting Claude. One of its two key reasons concerned fine-tuning, meaning additional model training for a particular task. Other solutions required extensive fine-tuning for each new simulation, whereas Claude, according to Anthropic's case study (which does not name a model version), delivered superior performance immediately. With Claude, Skillfully generates a large volume of job simulations weekly without complex model fine-tuning.